A support agent is helping a buyer with a B2B order form over a shared view of the page. The buyer says a field keeps being rejected, but the agent sees no sign of the problem. The Form Completion Assistant use case in the Zoom plugin for Claude names this challenge for Zoom co-browsing, where the agent follows the customer's form through the Zoom Cobrowse SDK: the agent can't see validation errors.

Its suggested fix is to add visual indicators that aren't masked. Masking is the privacy feature that hides selected fields from the agent. The example adds a CSS class to the field's parent element instead of the field itself:

```javascript
field.parentElement.classList.add("has-error");
```

Here `field` is the input that failed validation, and `has-error` is the class the developer uses as the visible error indicator.